**Comparison: campaign tools and group tools in the MailerLite plugin for Claude**

Of the 24 tools that the MailerLite listing in the Claude marketplace names, 15 concern campaigns or groups. The other nine cover subscribers, including imports. Setting the eight campaign tools beside the seven group tools shows where the two sets match and where they part.

| Verb in the name | Campaign tool | Group tool |
|---|---|---|
| create | `create_campaign` | `create_group` |
| list | `list_campaigns` | `list_groups` |
| update | `update_campaign` | `update_group` |
| delete | `delete_campaign` | `delete_group` |
| get subscribers | `get_campaign_subscribers` | `get_group_subscribers` |
| get one | `get_campaign` | none listed |
| schedule | `schedule_campaign` | none listed |
| cancel | `cancel_campaign` | none listed |
| assign | none listed | `assign_subscriber_to_group` |
| unassign | none listed | `unassign_subscriber_from_group` |

Five verbs are shared. Campaigns and groups each have a tool to create, list, update and delete, and each has a tool named for getting its subscribers.

Three tools exist only on the campaign side. `get_campaign` names a single campaign, and the MailerLite listing has no matching single-item tool among the group tools. `schedule_campaign` and `cancel_campaign` likewise have no group counterpart.

Two tools exist only on the group side, and they form a pair: `assign_subscriber_to_group` and `unassign_subscriber_from_group`. Both names join a subscriber with a group, one in each direction.

The arithmetic follows from the table. Five shared verbs plus three campaign-only tools make eight, and five shared verbs plus two group-only tools make seven.